**Letter to a new teammate: how we judge summaries from the Claude API**

Welcome aboard. You asked why our legal summarization prompt cannot ship after a few good-looking outputs. Prompts often need testing and optimization first, so we run an empirical evaluation built on success criteria we defined, mixing quantitative and qualitative methods.

Begin with the reference summaries, which are model answers written by legal experts. Three of our measures compare Claude's output against them.

ROUGE looks at overlap with the expert's text. Its emphasis is recall, which makes it our gauge of content coverage.

BLEU was developed for machine translation and can be adapted to summaries. It measures the precision of n-gram matches, meaning matching runs of consecutive words. When it rises, Claude's phrases and terminology resemble the reference more closely.

Contextual embedding similarity converts both texts into vectors, called embeddings, and computes how alike they are, often by cosine similarity. If the expert wrote "tenant pays for repairs" and Claude wrote "maintenance costs fall on the lessee," few words match, and this is the measure meant to credit shared meaning and context.

The other two methods involve a judge. In LLM-based grading, a model such as Claude scores each summary against a rubric. We tailor that rubric to our work, and it covers accuracy, completeness and coherence. In human evaluation, the legal experts read the generated summaries themselves. Their time is costly and the process is slow at scale, so we ask them to check a handful of summaries as validation before we deploy to production.

For your first task, run all three reference-based measures on last week's prompt revision and bring the rubric scores to our next meeting.